One field is the minimum that a Claude Cowork plugin's manifest needs, a lowercase, hyphenated name free of spaces and special characters:

```json
{
  "name": "plugin-name"
}
```

A fuller manifest adds a `description`, an `author` object containing a `name`, and a `version` that begins at `0.1.0` in semver's MAJOR.MINOR.PATCH form. Authors may also supply `homepage`, `repository`, `license` or `keywords`. According to Anthropic's create-cowork-plugin skill, the file that holds these fields is `.claude-plugin/plugin.json`.